Loop shape is an entry in the code-based cost profile of a Claude agent, and it has two parts. One is depth: the number of turns the agent loop runs. The other is accumulation: whether bulky tool results build up as those turns go by. A reviewer answers both by reading the code that constructs each request. What turns up relates to loop hygiene, which counts among the free wins in Claude API cost optimization, the levers that cut spend while leaving output quality intact.